The `disabled` thinking setting is not accepted by Claude Opus 5.6, Claude Sonnet 5.6 or Claude Opus 5.5. A Claude API request that sends it to any of these three models returns a 400 error. Dropping the `thinking` parameter is no workaround, since an omitted `thinking` gives adaptive thinking on these models. Adaptive, written `thinking: {type: "adaptive"}`, is the only setting they take, so thinking cannot be turned off on them.